**Promotion to Core (Model Context Protocol extensions)**

Promotion to Core is the step that moves an MCP extension, an optional addition to the Model Context Protocol, into the core specification. It happens through a Standards Track SEP, a formal proposal, and takes effect in a particular protocol revision, here called R. For any request that declares R or a later revision, the promoted feature is core behavior. Advertising the extension in the `extensions` capability field makes no difference for those requests: the feature applies whether the extension is listed or not.